**Prefill in the Claude Messages API**

Prefill means ending the request's `messages` with an `assistant` turn. The response `content` then continues directly from that last turn, which constrains the model's output. Given this input:

```json
[
  {"role": "user", "content": "What's the Greek name for Sun? (A) Sol (B) Helios (C) Sun"},
  {"role": "assistant", "content": "The best answer is ("}
]
```

the response `content` might be:

```json
[{"type": "text", "text": "B)"}]
```

Not every model supports prefill. On a model that doesn't, a `POST /v1/messages` request that ends with a partial `assistant` response returns a 400 error.